The Freeform breakout in Anthropic's agent-sdk-workshop repository starts with nothing pre-selected. Its configuration file, `config.py`, holds only commented-out stubs and an empty system prompt (the standing instructions given to the agent). This sets Freeform apart from the workshop's other breakout exercises, each of which hands the participant a pre-configured starting point with the tools already selected, the prompt already written and mock data already supplied.